A developer maintaining a research assistant spots a typo in an old entry of his agent's note history. He would like to fix that historical entry in place so that the history reads cleanly.

The Claude API's beta memory stores do not work that way. Each entry in a memory's history is a memory version, and once a version has been written, redaction is the only thing that can change it. Correcting the memory itself counts as a new change, so it adds another version and leaves the old one as it was.

Redaction does not rewrite the text either. When a redacted version is fetched with the Retrieve a Memory Version endpoint, `content`, `path`, `content_size_bytes` and `content_sha256` come back as `null`, and `redacted_at` shows that the redaction happened.